# The BotDelegate Class in the Zoom Plugin's Linux Video SDK Example

The Zoom plugin, kept under `partner-built/zoom-plugin` in the anthropics/knowledge-work-plugins GitHub repository, includes a C++ example of joining a Zoom Video SDK session on Linux. Its event handling lives in `BotDelegate`, a class that extends `IZoomVideoSDKDelegate` and overrides the SDK's event callbacks. The file BotDelegate.cpp includes "BotDelegate.h" and supplies bodies for callbacks covering the session itself, errors, users, passwords, host, manager and name changes, and raw audio. Most of them write a line with `printf`.

When the join succeeds, `onSessionJoin()` asks the SDK object, `video_sdk_obj`, for the current session and reports on it and on the local user:

```cpp
IZoomVideoSDKSession* session = video_sdk_obj->getSessionInfo();
if (session) {
    printf("  Session Name: %s\n", session->getSessionName());
    printf("  Session ID: %s\n", session->getSessionID());

    IZoomVideoSDKUser* myself = session->getMyself();
    if (myself) {
        printf("  My Name: %s\n", myself->getUserName());
        printf("  Is Host: %s\n", myself->isHost() ? "Yes" : "No");
    }
}
```

The counterpart, `onSessionLeave()`, prints `[EVENT] Session left` and sets `running_` to false. That member is a `std::atomic<bool>`, and it is the value returned by `isRunning()`.

Failures arrive through `onError(ZoomVideoSDKErrors errorCode, int detailErrorCode)`. The method first prints both numbers, then uses a `switch` to add a hint for five common cases. Two concern credentials: `ZoomVideoSDKErrors_Auth_Error` says that authentication failed and the JWT token should be checked, and `ZoomVideoSDKErrors_Auth_Wrong_Key_or_Secret` reports a wrong SDK key or secret. One, `ZoomVideoSDKErrors_Session_Join_Failed`, reports a failure to join. The last two concern passwords: `ZoomVideoSDKErrors_Session_Need_Password` means the session requires one, and `ZoomVideoSDKErrors_Session_Password_Wrong` means the session password was wrong. Any other code falls to the `default` branch and gets no extra message.